**The text block as the minimal citable unit**

The text block is the smallest unit that can be cited within a `search_result`, the Claude API block for your own content. Supported models such as `claude-opus-5-6` cite whole blocks, not substrings. In a Messages API citation, `cited_text` may therefore contain sentences the answer never used. Splitting `content` into smaller blocks gives finer-grained citations, as in this result with one topic per block:

```json
{
  "type": "search_result",
  "source": "https://docs.company.com/api-guide",
  "title": "API Documentation",
  "content": [
    {"type": "text", "text": "Authentication: All API requests require an API key."},
    {"type": "text", "text": "Rate Limits: The API allows 1000 requests per hour per key."}
  ],
  "citations": {"enabled": true}
}
```